Serving identity is the model that actually answered a request, and a Claude cost search verifies it, along with wiring, before believing any eval arm. Four checks apply. Record the model id from the API response, not from the config. Confirm that usage fields are present for each case. Run on an eval surface that reports those fields. Disable any auto-retry scoring that passes a case on either attempt. A result that lacks these wiring receipts does not count as evidence.